**Decision Guide: Where an Inbound Item Ends Up After Triage**

In the litigation-legal plugin of Anthropic's anthropics/claude-for-legal repository, correspondence from outside the company moves through four stages: read, triage, decide, and respond or escalate to a matter. A matter is an entry in the tracked portfolio, kept in `matters/`. Since inbound items have this distinct workflow, and since some never become tracked matters, the plugin stores them in `inbound/`, apart from `matters/` and from the outbound `demand-letters/` folder. The questions below cover the possible outcomes.

**Is the item related to a matter that already exists?** It is linked through the `related_matters` field in `_log.yaml`, the matter log. The file itself does not move and remains in `inbound/`.

**Should the item become a tracked matter of its own?** The triage hands off to `/matter-intake` with fields pre-populated. Once the matter is created, its `matter.md` cross-links back to `inbound/[slug]/`, the item's own folder.

**Was the item handled and closed with no matter needed?** It stays in `inbound/` as a record.

**Is the company's response to an inbound demand a counter-demand?** A counter-demand is an outbound demand, so the triage hands off to `/demand-intake` pre-populated. The new demand lives in `demand-letters/` and includes a cross-link that points back to the inbound folder.

The two handoff commands lead to different folders: `/matter-intake` is the route to a tracked matter, and `/demand-intake` is the route to an outbound demand. Both start with pre-populated information from the triage, and in both cases the new record links back to the inbound item.